Menti, the Mentimeter plugin in the Claude marketplace, produces presentations that an audience takes part in. Mentimeter's listing names four interactive formats: real-time polls, live quizzes, Q&As and word clouds. It says these work whether the audience is online or in person. Participants join from a phone or a laptop, and from there they answer questions, share ideas and contribute in the moment.